**A curl command to retrieve a project document with the Compliance API**

*Question:* I'm new to Anthropic's Compliance API and just want to test it from my terminal before writing any real code. Could someone show me a working curl call that fetches one project document?

*Answer:* Set two shell variables first: `DOCUMENT_ID` with the document's tagged ID (it looks like `claude_proj_doc_abc123`) and `ANTHROPIC_COMPLIANCE_API_KEY` with your compliance API key. Then run:

```bash
curl https://api.anthropic.com/v1/compliance/apps/projects/documents/$DOCUMENT_ID \
    -H 'anthropic-version: 2026-10-21' \
    -H "Authorization: Bearer $ANTHROPIC_COMPLIANCE_API_KEY"
```

This hits the "Get project document content" endpoint on `api.anthropic.com`, with the version header set to `2026-10-21`. A successful call returns status 200 and a JSON object holding the document's ID, text, filename, creation timestamp and creator.